A technical deep dive that puts speakers from Anthropic and from Cursor in one session is listed among the resources on claude.com, where it can be watched on demand. Aman Sanger, Co-Founder and CTO at Cursor, appears alongside two people from Anthropic: David Hershey, a Member of Technical Staff, and Dianne Penn, Head of Product Management (Research). The webinar carries the title "How Cursor is pioneering new coding frontiers with Claude Opus 4."